A florist delivery network exports Anthropic access events to CSV and later recomputes their hashes from the spreadsheet. Rows with a blank cell keep failing, since the file cannot say whether a value was missing or empty.

That difference matters to the Access Transparency transparency log, the beta Claude Platform feature that hashes each event into a leaf. Leaf versions `0x01` and `0x02` both always contain 11 required top-level keys, listed here in sorted order:

```python
REQUIRED = [
    "accessed_at", "accessor_department", "actor", "created_at", "id",
    "organization_id", "organization_uuid", "reason_code",
    "resource_details", "type", "workspace_id",
]
```

If the Compliance API's Activity Feed omits a required field or serves it as `null`, the key still appears in the leaf, with the value `null`. An empty string is a different value from `null` and yields different bytes. Rebuilding from the JSON as served, in place of the CSV, keeps the two cases apart.